**Collecting bulk output before it goes away**

"We'll pull the answers when the redesign ships," said the lead developer of a hiking trail directory. Claude had just rewritten thousands of trail descriptions in one bulk job, and the team saved only the job's ID. The redesign is six weeks out.

Six weeks is too long. The job ran through the Message Batches API, which processes Messages API requests asynchronously, and its results are available for 29 days after the batch's creation. The count starts when the batch is created, not when processing ends.

The team should copy the output into its own database soon after the batch ends. With the Java SDK, that means waiting until `processingStatus()` equals `MessageBatch.ProcessingStatus.ENDED`, opening `client.messages().batches().resultsStreaming(batch.id())`, and saving each description under its `customId()`, the identifier that the team gave each request.